**Another team keeps adding tools to the AgentCore Gateway that my Bedrock agent uses. Those new tools stay blocked until I review them, right?**

No. In the Claude Managed Agents beta on Amazon Bedrock, MCP tools come from an AgentCore Gateway, and the MCP toolset's permission policy extends to tools that the gateway adds later. The permission policy is the setting that decides whether calls need approval.

If the toolset is on `auto`, its default where available, a newly added tool can run without your approval. To require approval, set `{"type": "always_ask"}` in the toolset's `default_config.permission_policy` and on each `configs` entry that names another policy. Updating an agent doesn't reach its existing sessions.